**Q: I assumed I could send `page=2` to get the second page of telemetry destinations from the Claude API. Is that how it works?**

It isn't. On List Telemetry Destinations (`GET /v1/organizations/telemetry_destinations`), `page` is not a page number. It takes an opaque cursor, meaning a string that the API hands you and that you send back unchanged rather than build yourself.

Leave `page` out of your first request to get the first page. The response includes a `next_page` value; pass that value as `page` on the following request, and repeat with each new `next_page`.

```bash
# NEXT_PAGE holds the next_page value from the previous response
curl -G https://api.anthropic.com/v1/organizations/telemetry_destinations \
    --data-urlencode "page=$NEXT_PAGE" \
    -H 'anthropic-version: 2026-10-21' \
    -H "Authorization: Bearer $ANTHROPIC_API_KEY"
```